Colin, treasurer of a community theater, asks Claude for last quarter's profit and loss, and ticket revenue looks far too low. He doesn't know whether to write to Intuit or to Claude support.

For Intuit QuickBooks in Claude, the QuickBooks plugin, the first step is a comparison: Colin checks the numbers against what he sees in QuickBooks itself. If the data is wrong there too, he contacts Intuit.

Support is divided by topic. Intuit handles the Intuit sign-in, the QuickBooks subscription, and data in QuickBooks, through QuickBooks support at quickbooks.intuit.com/learn-support/en-us. Claude support handles the Claude account, the Claude plan, and installing the plugin. So a wrong revenue figure that also appears in QuickBooks is a question for Intuit, while trouble adding the plugin would be one for Claude support.